`context_management.edits` can hold both server-side strategies of context editing, a Claude API beta enabled with `context-management-2025-06-27`. Listing `clear_thinking_20251015` clears old thinking blocks, and listing `clear_tool_uses_20250919` clears old tool results, within one request. There is an ordering rule: with multiple strategies, `clear_thinking_20251015` must come first in the array. A minimal Python value that respects the rule looks like this:

```python
context_management={
    "edits": [
        {"type": "clear_thinking_20251015", "keep": {"type": "thinking_turns", "value": 2}},
        {"type": "clear_tool_uses_20250919"},
    ]
}
```